# A short glossary of Inference hooks controls

In a Claude Enterprise organization, Inference hooks hold chosen content until the organization's AI security server returns an allow or deny verdict. These terms appear on the settings page, which only Owners and Primary owners can configure.

**File verdict timeout (ms).** The time that the server has to answer a file check (beta). Values run from 1 to 10,000ms, and the default is 10,000ms. Transmitting the file frame, the request that describes the file, uses up part of this budget, and a late verdict counts as an unreachable server. The value is editable while **Check files** is off. **Save changes** or Enter stores it, and **Discard** drops the edit.

**Largest file size (MB).** The size limit for covered files, a whole number from 1 to 30 that starts at 30. One MB here equals 1,048,576 bytes. The same save controls apply, and the limit stops applying when **Check files** is off.

**Requests inspected (%).** The sampled share of traffic, where 0 turns inspection off and 100 inspects everything. Each request is sampled once for its whole conversation turn, so a conversation can be partly inspected. Unsampled requests and files go through unchecked, even under **Block the request**.

**Shadow mode.** A **Mode** option in which the server returns verdicts and a deny blocks nothing. It has no files-only variant, so trying file rules this way suspends blocking for prompts and tool calls too. Write down the previous **Mode** first, and restore it once the server's records look right.

**Validate tool calls.** A switch that holds the tool calls in each of Claude's responses until the server rules on them. It does nothing while **Enforce verdicts** is off, and it appears off and locked while **Check prompts and tool calls** is off.